**If my Compliance Access Key stops working, will I see a 404 or a 401?**

*I've read that authentication failures on the Compliance API show up as `Not found`, so I'm planning to alert on 404s to catch a dead key.*

That alert would miss the case. The bare 404 `Not found` is for requests with no key or with a key type the Compliance API doesn't accept. When the key is of an accepted type, either a Compliance Access Key (`sk-ant-api01-...`) or a Console Admin API key (`sk-ant-admin01-...`), and it fails to authenticate, the response is 401 Unauthorized on every endpoint.

A 401 indicates that the key is unrecognized, deactivated or expired. Retrying the same request won't help; re-enable or replace the key, then resend.